**Default and stopgap values of `prefix_mismatch_behavior`**

`prefix_mismatch_behavior` governs Claude Fable 5.2 requests that resend thinking blocks after `system`, `tools`, or earlier messages changed. Its default, `"error"`, yields a 400 error. The alternative, `"drop_block"`, needs the `thinking-binding-controls-2026-08-01` beta header and discards the affected blocks so the request continues. Use it in production only while you fix the edits, because dropping blocks can raise output tokens. Monitor the 400 errors or the `input_transformations` entries.